# How to Set Up and Run PromptEvaluator (Python)

`PromptEvaluator` is the Python class that Claude Academy's "Claude with Amazon Bedrock" course uses to test prompts. It wraps the evaluation pipeline and handles both dataset generation and model grading.

**1. Create the evaluator.** The class supports concurrency, which speeds up evaluation:

```python
evaluator = PromptEvaluator(max_concurrent_tasks=5)
```

Begin with a low value, such as 3, to avoid rate limit errors, and adjust it according to your API quota.

**2. Generate test cases.** The `generate_dataset` method needs a description of what the prompt should do (`task_description`), a specification of the inputs the prompt requires (`prompt_inputs_spec`) and the number of cases to create (`num_cases`). The course's athlete meal plan example looks like this:

```python
dataset = evaluator.generate_dataset(
    task_description="Write a compact, concise 1 day meal plan for a single athlete",
    prompt_inputs_spec={
        "height": "Athlete's height in cm",
        "weight": "Athlete's weight in kg",
        "goal": "Goal of the athlete",
        "restrictions": "Dietary restrictions of the athlete"
    },
    num_cases=3
)
```

Each entry in `prompt_inputs_spec` pairs an input name with a description of that input.

**3. Evaluate the prompt.** The `run_evaluation` method compares the prompt's output against expected criteria. It takes the dataset file, any extra grading criteria, and your `run_prompt` function, which receives one test case's inputs and returns the model's response:

```python
def run_prompt(prompt_inputs):
    prompt = f"""
    What should this person eat?
    
    - Height: {prompt_inputs["height"]}
    - Weight: {prompt_inputs["weight"]}
    - Goal: {prompt_inputs["goal"]}
    - Dietary restrictions: {prompt_inputs["restrictions"]}
    """
    
    messages = []
    add_user_message(messages, prompt)
    return chat(messages)

results = evaluator.run_evaluation(
    run_prompt_function=run_prompt,
    dataset_file="dataset.json",
    extra_criteria="""
    The output should include:
    - Daily caloric total
    - Macronutrient breakdown  
    - Meals with exact foods, portions, and timing
    """
)
```